**`doc-mock` in html-plan**

`doc-mock` is the html-plan element that shows real HTML, written in a `<template>`, inside a frame chosen with `frame="none|browser|phone|desktop|terminal"`. The mock renders at the design width `w` in a shadow root and scales down to the column. `h` clips the height, `url` and `title` fill the chrome, `label` sits above and `caption` sits below. Several mocks of one app share CSS through one page-level `<style data-mock-shared>…</style>`.

```html
<doc-mock frame="none" w="440"><template>
<div class="ui">
  <div class="ft"><span class="btn pri">Send</span></div>
</div></template>
</doc-mock>
```